"The key is intentionality, not intensity" is the reason given for treating bold maximalism and refined minimalism as equally workable in interface design. The same instructions ask Claude to choose an extreme tone and list possibilities to draw on: brutally minimal, maximalist chaos, retro-futuristic, organic/natural, luxury/refined, playful/toy-like, editorial/magazine, brutalist/raw, art deco/geometric, soft/pastel and industrial/utilitarian. Both the phrase and the list come from frontend-design, an example skill (custom instructions that extend Claude for a specific task) in Anthropic's article on creating Skills dated November 19, 2025.